**A web host adds two AI extras**

Alongside domains and storage, a web hosting company plans two add-ons. One gives subscribers an endpoint that relays their prompts to Claude and hands back the responses. The other is a dashboard where subscribers write instructions for automated helpers of their own. The company sees itself as plumbing and wonders whether either add-on counts as an offering that customers steer.

Both do. Claude Platform classifies offerings as promptable or non-promptable by what end customers can do. A model gateway or resold API access is a typical promptable offering: end customers send their own prompts and get Claude's responses, passed through. An agent or app builder is also promptable: end customers write instructions for agents of their own and get whatever those agents produce. The relay endpoint matches the first example, and the dashboard matches the second.